**The `slack_grid_channel` level under `sources`**

`slack_grid_channel` is a settings level under `sources` in the Anthropic Terraform provider's `anthropic_beta_claude_tag_slack_channel` data source (public beta), which reads a Slack channel set up for Claude Tag. The level holds a read-only `slack` block, documented as "Slack's own identifiers for the channel under that other workspace." The block has two strings: `channel_id`, starting with `C` or `G`, such as `C0456EFGH`, and `workspace_id`, starting with `T`, such as `T0123ABCD`. For `guest_policy` the paths are:

```
sources.guest_policy.slack_grid_channel.slack.channel_id
sources.guest_policy.slack_grid_channel.slack.workspace_id
```